Starting an app on a provisioned Cardputer-Adv takes two steps: move the highlight with the arrow keys (the keyboard's cursor keys also work) and press Enter. Pressing ESC inside a running app brings the menu back. The choices on offer are the top-level `/flash/*.py` files and all `.py` files under `/flash/apps/`. Nothing has to be pressed to reach this screen, since it comes up by itself after a brief boot log. This is the launcher menu as described by m5-onboard, the M5Stack onboarding skill in Anthropic's cwc-makers plugin.